`output_config` is the `MessageCreateParams` setter that receives the effort level in the Claude API Rust SDK (the `anthropic` crate, in beta), as `OutputConfig::new().effort(EffortLevel::High)`. Extended thinking is not part of it. Thinking has its own setter, `.thinking(...)`, which accepts a config such as `ThinkingConfigAdaptive::new()`. The model determines which thinking and effort settings are accepted.

```rust
use anthropic::types::messages::{EffortLevel, OutputConfig, ThinkingConfigAdaptive};

let params = params
    .output_config(OutputConfig::new().effort(EffortLevel::High))
    .thinking(ThinkingConfigAdaptive::new());
```